# How to key the configuration for `computer_toolset_20260801`

In the Claude Messages API, `computer_toolset_20260801` groups several member tools, such as `type`, `wait`, `zoom` and `triple_click`. The object that configures them individually is `ComputerToolsetConfigs`.

1. **Find the member name.** Use the name that the member's `tool_use` blocks carry. The wait action arrives with `name: "wait"`, so its configuration key is `wait`.

2. **Add a field only for members that need overrides.** `ComputerToolsetConfigs` has one field per member tool, and each field is optional. Every member is an accepted key.

3. **Leave other members out.** Wherever a member's key is absent, that member's defaults apply.

4. **Check the spelling of each key.** Unknown keys are rejected. The set of fields is the complete member set of this toolset version, so a name outside that set has no place in the object.

5. **Keep config types and input types apart.** Each member has a config object for its overrides and an input object for a single call. `ComputerWaitConfig` holds the config overrides for `wait`, while `ComputerWaitInput` describes one wait: a `duration` in seconds, with a maximum of 300. In the same way, `ComputerZoomConfig` holds the overrides for `zoom`, while `ComputerZoomInput` describes one screenshot of a rectangular region, whose crop is scaled up to fill the image budget so that fine details can be read. `ComputerTypeConfig` and `ComputerTripleClickConfig` play the config role for `type` and `triple_click`.